A private network, specifically an Azure Virtual Network, lets you restrict network access to Claude in Microsoft Foundry. The thing you add to the network is the Foundry resource, which is the level of the Foundry hierarchy that carries security and billing configuration and contains your Claude deployments. This step is optional, and Microsoft describes the procedure in its guide to configuring a private link for Foundry.